A `404` returned while creating an enrollment link (the link a Claude Platform vendor sends so a customer can apply to Anthropic for zero data retention, or ZDR) calls for a short checklist once the user profile ID is confirmed correct. Check that the Platform Zero Data Retention terms were accepted, and that the organization is set to **Customer use**. Allow a few minutes for access. If the error continues, ask the account team.